**Worked example: a custom pick key for the Claude Code rewind menu**

A developer wants the `o` key to choose the highlighted message in Claude Code's rewind menu and wants every other list left as it is.

The menu's message list runs on the Select actions, the ones that belong to generic select and list components. Their default keys work there, any bindings in the developer's `Select` block apply too, and `Home` and `End` jump to the two ends of the list. A binding for `o` under `Select` would therefore work, but it wouldn't be limited to this menu.

The `MessageSelector` context provides the limit. It defines no actions and no default bindings. Its purpose is to hold Select action bindings that apply to the rewind list alone. The developer runs `/keybindings` to open `~/.claude/keybindings.json` and writes:

```json
{
  "bindings": [
    {
      "context": "MessageSelector",
      "bindings": {
        "o": "select:accept"
      }
    }
  ]
}
```

Claude Code detects the change and applies it without a restart. Pressing `o` in the rewind menu now picks the highlighted message.

This arrangement dates from v2.1.283. In earlier versions the list paid no attention to `Select` bindings and relied on `messageSelector:up`, `messageSelector:down`, `messageSelector:top`, `messageSelector:bottom` and `messageSelector:select`, while keys such as `Shift+K` and `Shift+J` jumped to the ends by default. If the developer's file already binds one of those older names, the binding carries on in this list as the Select action that does the same job.